A veterinary clinic's Java service drafts appointment reminders with Claude. To learn why a call failed, its developer searches the exception's message text for words like "rate" or "overloaded", and the matching is fragile.

The Claude Java SDK offers a typed answer. `AnthropicServiceException`, from `com.anthropic.errors`, has an `errorType()` method meant for classifying errors in code. Wrap the Claude API call in a `try` block and catch that exception:

```java
try {
    client.messages().create(params);
} catch (AnthropicServiceException e) {
    e.errorType().ifPresent(type ->
        System.out.println("Reminder failed, error type: " + type)
    );
}
```

The method returns `Optional<ErrorType>`, so the value may be absent, and `.ifPresent(type -> ...)` is the way to consume it. Values include `RATE_LIMIT_ERROR` and `OVERLOADED_ERROR`, which lets the clinic's service tell those two failures apart without parsing any message strings.